On Claude Haiku 4.5, the two newer versions of the Claude API code execution tool are accepted but add nothing. A request with `code_execution_20260120` or `code_execution_20260521` as the tool type behaves as it would with `code_execution_20250825`, meaning Bash commands and file operations. The cause is that programmatic tool calling, where sandbox code calls the request's other tools, isn't available on Claude Haiku 4.5, and neither is the REPL state persistence that depends on it.